**Making a local CSV readable inside the container**

For a Claude Managed Agents agent to read a CSV at an absolute container path such as `/mnt/session/uploads/sales_data.csv`, two steps are needed in Python. The file is first uploaded through the Files API, a beta feature. Its ID and the desired path are then given as `file_id` and `mount_path` when the session is created. The upload call is `client.beta.files.upload`, and the mounting parameter is `resources`:

```python
dataset = client.beta.files.upload(file=("sales_data.csv", f, "text/csv"))

resources=[{"type": "file", "file_id": dataset.id,
            "mount_path": "/mnt/session/uploads/sales_data.csv"}]
```